# Glossary: terms that come up in a Claude Enterprise MCP tunnel setup

**Owner.** A member with the Owner or Primary Owner role, who performs the claude.ai steps while an engineer deploys the tunnel stack.

**`mcp-proxy`.** The stack's proxy. It needs a server certificate issued by a certificate authority (CA) that the tunnel trusts.

**Your own server certificate.** The first of three certificate options, and the only one in which the CA key stays out of the deployment. In exchange, you create a dedicated CA and take on issuing and renewing the certificate.

**Your own CA.** The second option. You create the CA, and its key lives in the deployment.

**Your own certificates.** The collective name for the two options above. Check them in that order before falling back to the third, take the first that fits, and let the Owner know whether a setup token is needed. With either of them, the Owner creates none.

**Setup token.** The credential behind the third option, which also leaves the CA key in the deployment. The stack's setup component uses it to add a CA through the tunnel certificate API, which is in beta. Its holder can add or revoke a CA on the tunnel. It is displayed once and lasts 1 day, or 7 days when that is chosen under **Expires in**.

**Connect token.** Made with **Create connect token** on the tunnel's page, with a name and a lifetime. A tunnel client that connects with it can receive any of the tunnel's requests. It appears once, so copy it and note the expiry date.

**Research preview tunnel.** A tunnel whose page has a **Beta** badge, shows **Beta token**, or has no **Connect tokens** section. Read the guidance on upgrading from research preview before doing anything else.